**`databricks-aibi-dashboards`**

The `databricks-aibi-dashboards` skill ships with the Databricks plugin for Claude and exists to create Databricks AI/BI dashboards. Its own description states that it must be used whenever Lakeview dashboards are being created, updated or deployed, and gives the reason: Databricks dashboards have a unique JSON structure. The description also carries a warning marked CRITICAL that all SQL queries must be tested.